**Hosts first, pilots next, then everyone else**

Hosts come first when a new Claude Desktop release goes to devices that use preinstalled programs over SSH. Every host receives the release's two programs, the remote server and Claude Code, which are checked and kept alongside the earlier versions. A single pilot device per operating system is updated next, and its user opens a session on each kind of host. The remaining devices get the release last. This order applies while updates are held with `disableAutoUpdates`.